**I figured unmapped model IDs would just pass through to our gateway, but my self-hosted Managed Agents server refuses a model one of our agents names. What's missing?**

Probably an entry in `inference.gateway.model_map`. Under the `gateway` provider, a self-hosted Claude Managed Agents server uses that map to turn each model ID an agent can name into the ID the gateway expects, and it refuses any model with no entry. List every model your agents use, and quote every value:

```yaml
inference:
  provider: gateway
  gateway:
    url: "https://llm-gateway.example.com/v1/model/{model}/invoke"
    format: bedrock-invoke
    model_map:
      claude-opus-5-6: "us.anthropic.claude-opus-5-6"
      claude-sonnet-5: "us.anthropic.claude-sonnet-5"
```

The keys are Claude API IDs, and the values are your gateway's IDs.